**A text editor call fails: which field can report it?**

Suppose Claude calls the text editor tool, the application runs it, and the edit can't be applied. The request to the Claude API has no wait tool, and nothing in the conversation is async. The application can still mark the first result as an error with `status`, because `failed`, like `completed`, works on the first result of every tool that the application runs:

```json
{
  "type": "tool_result",
  "tool_use_id": "toolu_01",
  "content": "The file doesn't exist.",
  "status": "failed"
}
```